**Q: My team keeps its website content in Agility CMS. Is there a way to get Claude working in there directly, and whose access does it use?**

Yes. The Claude marketplace lists a plugin called Agility CMS. It is for finding, writing, publishing and modeling content in Agility CMS, as well as building pages and wiring up front ends that display that content.

The plugin works through the official Agility CMS MCP server. MCP stands for Model Context Protocol, and an MCP server is what connects Claude to an outside system. As for access, the plugin uses your own Agility account permissions. The marketplace listing has an "Add to Claude" link for adding it.